**Q: I'm building a third-party Claude Code plugin and noticed `$.telemetry`. I assume any installed plugin can call it to record analytics events?**

No, only a built-in or official plugin can. Claude Code's built-in `telemetry` mod (a plugin whose behaviour lives in a hooks module) hooks the two events of `$.telemetry`, which are `log` and `mark`. Where the engine has no such noun on `$`, the mod adds it in the `engine.create` fold.

Through those events, a built-in or official plugin can record an event as a first-party analytics row, and rows are sent in batches. Rows and marks from other installed plugins are refused, so a third-party plugin like yours cannot record through it. Wherever Claude Code's analytics are off, the `telemetry` mod sends nothing.